A grant writer at a nonprofit notices that she pasted the wrong funder's guidelines while her drafting agent is already deep in the work. The app's halt control merely closes the browser's connection, and the developer wants the agent itself told to stop.

For a running Claude Managed Agents session (beta, TypeScript SDK), the way to do that is an ordinary event sent like any other:

```ts
await client.beta.sessions.events.send(session.id, {
  events: [{ type: 'user.interrupt' }],
})
```

The stop is not instant. The session keeps running until it reaches a safe boundary and then goes idle. The client should therefore keep draining the event stream, showing something like "Stopping", until it sees `session.status_terminated` or a `session.status_idle` whose `stop_reason.type` is not `requires_action`. One exception applies: an interrupt sent while the session is paused at its budget is accepted and ignored.